# Reply to a Colleague: Why One Reworded Tool Description Broke Open Chats

Hi Marta,

You asked why conversations on Claude Opus 5.6 started failing after you changed "fetches" to "retrieves" in the `lookup_order` tool description. The 400 error you pasted says a thinking block `is bound to a different conversation`. That wording marks a failed prefix check, which the Claude API reference calls the conversation check.

Claude Opus 5.6 has preserved thinking. When it produces a thinking block, it writes into the block's `signature` a fingerprint of the prefix, meaning `system`, `tools`, and all earlier messages. On each request the API holds that record against whatever now comes before the block. The request you sent just before is never consulted, so sending the new description twice doesn't make it the accepted version.

One word in a tool description is enough to count as a change. The same goes for editing, inserting, moving, or removing any earlier message, regardless of its role, and for touching text that sits ahead of a thinking block within that block's own message.

You also noticed that the Claude Opus 5 deployment didn't react. On the Claude API that model doesn't run the check, and blocks it produced aren't covered. The check, available on the Claude API and some cloud platforms, applies to blocks from a preserved-thinking model sent to a preserved-thinking model.

For the chats that were rejected, send `prefix_mismatch_behavior: "drop_block"` on their later requests. It goes in `thinking.block_binding` and needs the beta header `thinking-binding-controls-2026-08-01`. Limit it to those chats. Dropping thinking has a cost, and turning it on for all conversations would only hide the errors.